An analyst who wants an attestation's end date, its present value, its earlier value and the raw action name has to look in two objects of the mapped event. This holds for Anthropic Compliance API activities of type `org_security_control_attestation_updated` converted to Open Cybersecurity Schema Framework (OCSF) 1.6.0. The earlier value and the action sit in `unmapped`, as `unmapped.previous_status` and `unmapped.action`. The end date (`review_date`) and the present value (`status`) sit under `entity.data`. None of the four is transformed on the way.